Throwing away a batch ID straight after canceling can mean overlooking usable output. Some requests in the batch may have been processed by Claude before the cancellation, and their results might still be there. The way to proceed on the Message Batches API is to keep checking the batch periodically, just as when waiting for ordinary completion. Cancellation is finalized, and any partial results can be looked for, once `processing_status` has become `ended`.